The marketplace you add and the suffix you install from are spelled differently when setting up Anthropic's Claude API skill as a Claude Code plugin. `/plugin marketplace add anthropics/skills` comes first and uses the repository name. The install command that follows uses `anthropic-agent-skills` after the `@` sign. Telling Claude Code "Install the claude-api plugin from the anthropics/skills plugin marketplace" avoids typing either command. For the manual route, the second command in full is `/plugin install claude-api@anthropic-agent-skills`, which installs the `claude-api` Agent Skill.